**Troubleshooting server-side compaction on the Claude API**

Compaction summarizes a long conversation and continues from the summary. The identifiers and defaults below are those given in the Claude Cookbook context engineering notebook of March 20, 2026.

*Compaction never happens.*
Check the names first. The feature's identifier is `compact_20260112`, and its beta header is `compact-2026-01-12`. Then check the size of the conversation. Compaction is started on the server by a token threshold, and `trigger` defaults to 150K tokens, so a conversation that stays below that level does not reach the default threshold.

*I want compaction at 30K tokens.*
The minimum for `trigger` is 50K, so pick a value at or above it. Besides `trigger`, the configurable options are `instructions` and `pause_after_compaction`.

*A detail from early in the conversation has vanished.*
Compaction is lossy by design. It works on the entire transcript, folding user messages, assistant messages, tool calls, tool results and any previous compaction blocks into one summary. This lets it handle all context growth, but an overly aggressive summary can drop context that seemed minor and turns out to be critical later.

*The summaries run but miss what my agent needs.*
Default behavior is enough to get started. The quality of a summary, however, depends on the guidance that you supply, and the default compaction prompt can be replaced with one that preserves what your agent relies on. The same holds for the memory tool, which stores notes outside the context window: how useful those notes are depends on how you guide the agent's writing.